The Review gates table in a guide written by `/legal-clinic:build-guide`, a skill in the legal-clinic plugin of Anthropic's claude-for-legal repository, says which student work product needs the supervising attorney's review. Three rows are fixed to the supervisor. The four rows marked `[gate]` take whatever the supervisor chose during the interview.

```markdown
| Work product | Gate |
|---|---|
| Intake summary | [gate] |
| Memo (internal) | [gate] |
| Client letter — routine | [gate] |
| Client letter — substantive | supervisor (fixed) |
| Draft filing | supervisor (fixed) |
| Court-facing status | supervisor (fixed) |
| Research roadmap | [gate] |
```